# Worked example: fact-checking an investor update with a dynamic workflow

OrbitCart, a fictional online cycling-gear store, has a draft `investor_update.md` with 10 claims and a `sources/` directory of four documents. The draft states Q2 revenue of $4.8M, while `monthly_sales.csv` sums to $4.61M. It reports an NPS of 71, and the survey says 62. No document mentions the June flash sale. The job is to judge every claim using the Claude Agent SDK.

**As a single agent.** Claude keeps each interim finding in its own context window. For next quarter's update, the reusable part is the prompt.

**As subagents.** A lead agent spawns workers, and their verdicts gather in the lead agent's context window. The worker definitions can be used again, but Claude orchestrates turn by turn. There is no guarantee that all 10 claims are handed out, that the verdicts are merged at the end, or that a verdict such as "NPS of 71 contradicts the survey" is ever double-checked.

**As a dynamic workflow.** Claude writes a JavaScript orchestration script, and the Claude Code runtime (v2.1.154 or later) executes it. The script spawns verifier and skeptic subagents and keeps their findings in script variables. Every claim gets the same treatment, and what can be repeated is the orchestration itself.

After the run, the script remains as a file under the session's directory in `~/.claude/projects/`. The team can read it to see how claims were routed, save it, edit it, and re-run it. The price is tokens, because spawning many subagents consumes meaningfully more of them than one agent's session does.